Monday's release of an internal add-on at a travel company turned out to be faulty, and support staff who use it with Claude are complaining. The release manager wants everyone back on last week's build.

The Claude API's Update Plugin endpoint changes which stored version of an organization-owned Plugin is served to members, and rolling back to an earlier version is one use for it:

```
POST /v1/organizations/plugins/{plugin_id}
```

He should weigh a side effect before calling it. The update pins the served version. From then on, uploads through this API are still stored, but they no longer change what members receive, so uploading a fixed build would not by itself put it in front of the support staff. Pinning cannot currently be undone, either through the API or in claude.ai.